**Q: I'm new to all this and saw a plugin called "Linear" in the Claude plugin marketplace. What is Linear itself, and who is it meant for?**

Linear is an issue tracker, the platform that the Linear plugin connects to Claude Code. The plugin's marketplace listing calls it a "modern issue tracker" and describes its interface as "fast, streamlined" and "designed for product teams." Those descriptions are the listing's own characterization of Linear. The listing also says that the plugin "integrates seamlessly" with that interface. In practice, the plugin lets you work with Linear's issues from Claude Code: filing bugs, tracking feature requests, updating project statuses and querying the issue backlog.